Priya, a product manager who works in Claude Code, heard that colleagues get shareable documents drafted from their terminal sessions. She scrolled through the slash commands looking for one that does this and found nothing.

The feature she wants is Claude Docs, Claude's template for a document that other people read and edit, and there is no command to find. Claude Docs reaches Claude Code as a claude.ai connector. To check whether her session has it, Priya runs this at the Claude Code prompt:

```text
/mcp
```

When the connector is connected, the list shows an entry named `claude.ai Claude Docs`. From then on she asks for the document in plain language. On Team and Enterprise plans, the Docs template also has to be turned on for the organization, which an Owner does under **Organization settings > Artifacts** on claude.ai.